# Worked example: moving the knowledge-wiki quickstart from `quickstart` to `mini`

A developer is trying the knowledge-wiki quickstart from the anthropics/claude-quickstarts repository, which turns a corpus of filings into a wiki. The corpus comes in tiers, and `core` is the default. She wants to see the mechanics first, so she picks `quickstart`, a set of 8 short deal-window filings:

```bash
python3 fetch_data_room.py --tier=quickstart
```

The script needs network access and writes one `.txt` file per document, so `data_room/docs/` now holds 8 files.

Later she wants more documents. Her options include `mini`, the 26 smaller deal-window filings, which together have less text than `core`; `standard`, with 37; and `full`, all 42 deal-window filings, which leaves out the FY2022 annual report that `core` includes. She chooses `mini`.

Fetching straight away would fail, because the script stops when it finds another tier's files in the folder. The build reads whatever `data_room/docs` contains, so she empties the folder first and then runs:

```bash
python3 fetch_data_room.py --tier=mini
```

This time she counts 26 `.txt` files.

Two optional scripts come after the fetch:

```bash
python3 fetch_real_deck.py
python3 make_analyst_docx.py
```

The first downloads 6 slides of a real board deck, about 1 MB. The second regenerates a Word note that already ships in `example_data/`. She runs the first and skips the second. When the notebook reaches its normalize step, it adds the two synthetic files to her 26 filings, and it adds the deck as well because she fetched it.